Seeing at a glance where the problems are and who needs help calls for more than plain rows of text. Visual status indicators and data bars display state and progress, dropdown menus simplify changing a task's status or priority, and hovering over a cell comment reveals details drawn from the original messages and documents. A user can request all of these by asking Claude in Claude.ai to build the project tracker as an Excel file.